# Troubleshooting Multi Round-Trip Requests in MCP

These entries apply to MCP servers and clients on the 2026-07-28 specification. In its Multi Round-Trip Requests (MRTR) pattern, a server replies with an `InputRequiredResult` that can hold `inputRequests` (requests the client must fulfill) and `requestState` (server context the client echoes on retry).

## The client is asked for an elicitation it cannot perform

The fault is on the server. It MUST NOT place anything in `inputRequests` that the client has not declared in its capabilities. If `elicitation` is undeclared, no `elicitation/create` request may appear. Have the server read the client's capabilities before composing the map.

## The server rejects state on a request the client sent concurrently

Check whether the client attaches a stored `requestState` to all outgoing traffic. That field and `inputRequests` belong to the retry of the original request only, and using them for any parallel request is prohibited. The rejection is expected when the server follows the recommended practice of embedding an identifier for the originating request, such as the method name plus a digest of its salient parameters, and refusing state on a request that does not match. Track the state per original request.

## A one-time action ran twice from the same state

The server probably relied on the recommended replay checks alone: authenticated principal, short TTL and originating-request identifier. Those limit the replay window and stop cross-user and cross-request reuse, but the same user can still resend a matching request before expiry. Where a given `requestState` must be consumed at most once, as with one-time redemptions, the server MUST enforce that invariant server-side.